Kwame takes part in a Model Context Protocol (MCP) working group as a Participant. He thinks the group's founding document no longer reflects what the group does, and he is tempted to edit the text himself and mention it on the next call.

Charter changes in the MCP project follow a defined route, which is the same for working groups and interest groups. A Lead, a Facilitator or a Core Maintainer proposes the change. Core Maintainers approve it. The change is then recorded in the charter's Changelog. Participants are not among those who propose amendments, so Kwame brings his wording to the group's Lead and asks for it to be put forward. One limit applies to any amendment: a charter cannot override the project's operating rules for groups, which change only through a Process SEP (Specification Enhancement Proposal).